"Evals for subjective, stateful agents," Descript's session at Anthropic's Code w/ Claude 2026 developer conference, covered what the team's evaluation (eval) system turned into as well as how it was built. The session description says that the rubric-driven, replayable system evolved into a development flywheel. What powers that flywheel, according to the same description, is dissatisfaction signals from real users.